Even when your application answers a tool call with JSON, the Python that Claude is running gets it as plain text and must decode it, for instance with `json.loads`. Arguments travel the other way packed into a single dict. Those are the calling rules for tool functions in programmatic tool calling, where Claude invokes your tools from a code execution container on the Claude API (tool version `code_execution_20260120` or newer). The returned string is exactly the text of your `tool_result`.

```python
text = await query_database({"sql": "<sql>"})
rows = json.loads(text)
```